Amazon Bedrock and Google Vertex AI do not offer the Claude Files API, the feature that lets a developer upload a file once and then point Messages API requests at it with a `file_id` in a content block. An application that reaches Claude through either platform therefore has no Files API upload step, and it cannot use a content block source such as `{"type": "file", "file_id": ...}` to refer to a stored upload.